**Briefing: the Apify plugin for Claude**

*What it is.* Apify has a plugin listing in the Claude marketplace on claude.com, and it can be added to Claude from that page. The listing's tagline reads "Extract data from any website with thousands of tools."

*What it covers.* The tools on Apify are known as Actors. Apify's listing says that they extract structured data, and it names these targets: social media, e-commerce, search engines, maps and travel sites. It adds that any other website is also possible.

*Tools with the prefix.* Four entries in the plugin's tool list start with `apify--`, written with two hyphens. They are `apify--rag-web-browser`, `apify--screenshot-url`, `apify--web-fetch` and `apify--website-content-crawler`. No other tool in the list carries this prefix.

*Documentation and problem reports.* Two tools in the plugin concern Apify's documentation. One is `search-apify-docs` and the other is `fetch-apify-docs`. Both contain the word "apify" in the middle of the name, joined by single hyphens, which sets them apart from the four prefixed tools. The plugin also includes a tool called `report-problem`.

*How much detail the listing gives.* The tools appear in the listing as names only, in alphabetical order. The list begins with `abort-actor-run` and ends with `search-apify-docs`.